The Admin API accepts the same federation issuer and federation rule values for GitHub Actions that the Claude Console wizard does. These resources configure Workload Identity Federation (WIF), which lets workflows trade GitHub identity tokens for short-lived Anthropic access tokens. The issuer, for instance, has these values by either route:

```json
{
  "name": "github-actions",
  "issuer_url": "https://token.actions.githubusercontent.com",
  "jwks": { "type": "discovery" }
}
```

The fields of the federation rule carry over in the same way.